The token endpoint at a warehouse inventory company returns only `access_token` and `token_type`. Its developer is preparing for customers' agents to run stock checks through the company's MCP server, and asks how anyone will know when to fetch a fresh token.

With Claude Managed Agents, the caller is Anthropic. It presents a workload authorization grant, a short-lived JWT that identifies an agent and its organization, and receives an access token in return. The feature is in beta, with access by request. The response should always include `expires_in`, because that value lets Anthropic renew the token before it expires:

```json
{
  "access_token": "eyJhbGciOiJSUzI1NiIs...",
  "token_type": "Bearer",
  "expires_in": 300
}
```

The developer adds the field to every successful response. Renewal then happens when Anthropic signs a new grant.